When the Anthropic CLI (`ant`) keeps using `ANTHROPIC_API_KEY`, `ANTHROPIC_AUTH_TOKEN` or `ANTHROPIC_BASE_URL` although a profile was named, two explanations are worth checking on 2.17.0 or later. The command may be `ant beta:worker`, where the `--profile` flag has no effect. Or the profile was chosen through the environment, in which case those three variables keep priority over `ANTHROPIC_PROFILE`.